Zapier is listed in the Claude marketplace as a connector, at claude.com/marketplace/plugins/zapier-connector. According to the listing, it connects Claude to 10k+ apps. The listing names three uses: taking one-off actions from a chat, building automations that run on their own, and managing app connections in one place. The page has an "Add to Claude" link.